The Feature Factory, the development system that Twilio's Michael Carpenter built with Claude Code, learns as it goes. Carpenter described two mechanisms behind this. He built hooks that catch new learnings whenever an error occurs, and he built custom skills that capture domain knowledge from every session. He called this learning "the real leverage" of the system, beyond its pipeline of specialized subagents.